**Reference: the ready-made connectors in AnythingMCP**

AnythingMCP, listed in the Claude marketplace, supplies ready-made connectors that link Claude to business systems. Its listing sorts a selection of them into seven groups and adds that there are many more, so the names below are examples from the catalog and do not exhaust it.

- **German and European business software:** weclapp, DATEV, easybill, Billbee, Xentral, Personio, Lexware, Shopware, ScopeVisio, Odoo, Bitrix24 and Deutsche Bahn.
- **E-commerce and marketplaces:** Etsy, WooCommerce, Magento, Amazon Seller Central, eBay, Kaufland, Vinted and Mercado Libre.
- **Shipping:** DHL, DPD, GLS, Sendcloud and Shipcloud.
- **Payments and finance:** Mollie, GoCardless, Adyen, Wise, Stripe, Bundesbank and VIES VAT validation.
- **CRM and sales:** Pipedrive, Zoho, Close, Attio, Apollo and HubSpot.
- **Messaging and social:** Telegram, WhatsApp Business, Discord, Reddit, Pinterest and LINE.
- **Open data:** Deutsche Bahn, Destatis, Handelsregister, OpenPLZ, Companies House, Nominatim and NINA.

A few placements are easy to get wrong. Deutsche Bahn is named twice, once under German and European business software and again under open data. Shopware sits in the business-software group, while WooCommerce and Magento sit under e-commerce. Bundesbank and VIES VAT validation are filed under payments and finance, although a reader might look for them among the open-data connectors. SAP appears in none of the seven groups, but the headline of the AnythingMCP listing names it first among the systems that Claude can be connected to.